**When an application needs positions on a 0 to 1000 scale**

Some programs store bounding boxes on a normalized scale, for example 0 to 1000, independent of image size. Asking for that scale in a Claude API prompt works poorly, so the conversion belongs in the developer's code after the response arrives. Whether the call goes to one of the Claude 4.7 and later models or to another Claude model, the prompt should name the format directly. A request such as "give the button's bounding box in absolute pixel coordinates" does that.